**Why [0.97, 0.34] turns into [0.944, 0.331]**

A text embedding that starts as [0.97, 0.34] and ends up as [0.944, 0.331] has been rescaled to a magnitude of 1.0. Two-number vectors treated this way can be plotted as points on a unit circle. A developer building a retrieval-augmented generation (RAG) pipeline for Claude usually does not calculate this by hand, because embedding APIs typically handle it on their own. The step is called normalization, and these example values come from Claude Academy's "Building with the Claude API" course.